**I'm pretty new to Claude and completely missed the Tokyo event. Am I out of luck, or did any of it get recorded?**

You can still catch up, because material from Code w/ Claude 2026 Tokyo was recorded and is available to replay. The recorded content is described as three kinds: keynotes, demos, and conversations with the teams behind Claude. The event's page on claude.com puts it this way: "Keynotes, demos, and conversations with the teams behind Claude. Recorded at Code w/ Claude 2026 Tokyo and ready to replay."